**Our Agent SDK setup combines a system prompt with a hierarchy of `CLAUDE.md` files. What does that turn into in Claude Managed Agents?**

It turns into one string. The Claude Agent SDK's `system_prompt` option (`systemPrompt` in TypeScript) and the `CLAUDE.md` hierarchy both map to a single `system` field on the agent in Claude Managed Agents (beta, header `managed-agents-2026-04-01`). In Python you set it when creating the agent:

```python
agent = client.beta.agents.create(
    name="weather-agent",
    model="claude-opus-5-6",
    system="You are a concise weather assistant.",
)
```

The field's spelling differs in a few SDK languages: C# and Go call it `System`, and Ruby calls it `system_`. Because the string is part of the agent, an update that changes it produces a new server-side version of that agent.